**Changelog for an in-house Python wrapper around the Claude API, with reasons**

This wrapper serves Claude models that return thinking, the reasoning delivered in `thinking` content blocks.

**Fixed: crash on the first block.** The wrapper used to take the answer from `content[0]`. A response that includes thinking opens with a `thinking` block, and that block has no `text` field. Blocks are now chosen by `type`:

```python
answer = "".join(
    block["text"] for block in response["content"] if block["type"] == "text"
)
```

**Changed: `display` is set explicitly.** Callers saw thinking blocks holding only a signature, which is the output of `"omitted"`, the default on many models. The wrapper now adds one key to its existing `thinking` settings:

```python
thinking["display"] = "summarized"
```

**Fixed: textless blocks are no longer discarded.** With a signature present, such a block is valid, so it's returned in the conversation history like every other block.

**Changed: large requests stream.** A Claude SDK can turn away a non-streaming request that could last over 10 minutes, and big `max_tokens` values were hitting that check. The wrapper streams them and obtains the final message from the SDK's helper.

**Fixed: streams dying during thinking.** The client's timer now resets on each event. Raising the timeout is the alternative, which we used for the proxy.

**Added (beta features): status display.** Callers can pick `display` `"titles"` in place of summaries, to show what Claude is working on. Thinking titles reach streaming requests only, and some blocks have none. A streamed estimated token count, also in beta, indicates progress during thinking.